**Forks, wrong checkouts and SSH aliases when continuing a cloud session locally**

An error that lists two repositories, yours and a Claude Code cloud session's, means you tried to pull the session into a checkout of some other repository. A fork doesn't qualify as the same one. A remote such as `git@work:owner/repo.git` is treated differently: Claude Code can't derive a hostname from that SSH host alias, so it requests confirmation, and the checkout is accepted if the owner and repository name agree with the session's. These checks are part of running `claude --teleport`.